A computer science student is building a timetable app for his final project. He has picked a design but is unsure it will hold up, and he also wants tests to drive the code he writes with his AI agent.

Two commands in the Matt Pocock's Skills plugin, listed in the Claude marketplace, fit these needs:

```
/grill-me
/tdd
```

`/grill-me` stress-tests a decision. The listing describes grilling sessions as stress-testing a person's thinking before code is written, and presents grilling as its remedy for misalignment because it clarifies intent before building.

`/tdd` runs test-driven development, which the plugin carries out with red-green-refactor loops. TDD is one of its remedies for non-functional code.

The student would first run `/setup-matt-pocock-skills` once in his repo, then use `/grill-me` on his design choice and `/tdd` when he starts writing code.